Deployment events are the webhook events that Claude Managed Agents (beta) emits for scheduled deployments, the resources that let an agent start sessions on a cron schedule. Every lifecycle change of a deployment produces one, so pausing, unpausing and archiving are each reported. An application that receives these webhook events can react to the new state without polling the Deployments API. They appear under the **Deployment events** tab in the list of supported webhook event types.